# Worked Example: Two Rounds of Compiler Errors in a Zoom Windows SDK App

A developer is writing a C++ app with the Zoom Meeting SDK for Windows and consults the troubleshooting checklist in the Zoom plugin, found at `partner-built/zoom-plugin` in Anthropic's knowledge-work-plugins repository. The checklist treats Visual Studio errors during compilation as build issues, distinct from runtime issues like authentication or meeting joins. Both errors below are build issues.

**Round one.** The build stops with `Error C3646: 'GetAudioJoinType': unknown override specifier`, and a file handling raw video reports `Error: use of undefined type 'YUVRawDataI420'`. Following the checklist, the developer moves `meeting_audio_interface.h` above `meeting_participants_ctrl_interface.h` and adds `zoom_sdk_raw_data_def.h`, which is needed when using raw video data.

**Round two.** The next build produces:

```
Error C2259: 'AuthServiceEventListener': cannot instantiate abstract class
note: due to following members: 'void IAuthServiceEvent::onNotificationServiceStatus(...)': is abstract
```

A C++ class stays abstract until every pure virtual method it inherits, meaning a method that the interface requires the derived class to supply, has been implemented. The checklist counts 6 such methods in `IAuthServiceEvent` and 9 in `IMeetingServiceEvent`, and all of them must be implemented. That includes methods declared inside `#if defined(WIN32)` blocks. Here the note names `onNotificationServiceStatus` as the member still abstract, so the developer implements it and checks the rest of both interfaces.

Last, the developer applies two more checklist items: marking the implementations with the `override` keyword so that signature mismatches are caught, and comparing each method signature with the SDK headers to confirm an exact match.